**Reasons attached to `content_unavailable`**

`content_unavailable` marks a Claude Enterprise Compliance API local session message whose content cannot be returned. It is a `provenance.type` value, the message's `content` array is empty, and `provenance.reason` gives the cause:

- `not_captured`: no content is available for the turn.
- `client_aborted`: the client disconnected or canceled before the response completed.
- `cmek_key_revoked`: reserved for an unavailable customer-managed key, and not currently returned.
- `retention_elapsed`: the content aged past retention.
- `oversize`: one message exceeded the per-message size bound.